To track how many people use Claude in Office, a Claude Enterprise organization reads the per-day entries of `GET /v1/organizations/analytics/summaries` (Get Activity Summaries, `read:analytics` scope). The numbers are present only once the per-product breakdown is enabled for the organization; until then the keys are left out. Users over a rolling 30 days are in `office_agent_monthly_active_user_count`, users over a rolling 7 days in `office_agent_weekly_active_user_count`, and users on the day itself in `office_agent_daily_active_user_count`. The field names share the prefix `office_agent_`.